`/handoff` is the command in Anthropic's Design plugin (`anthropics/knowledge-work-plugins`) that generates a developer handoff spec.

```
/handoff
```

Given a Figma link, it produces a complete spec with measurements, design tokens, component states, interaction notes and edge cases. Figma is not a requirement, since the command also works standalone from a description or a screenshot. Exact measurements and tokens are what the Figma MCP, the plugin's connector to Figma, contributes when it is attached.